The message `Local sessions are not available.` describes the state of the endpoints, not of any one session. The Claude Compliance API sends it with a 404 from the local session endpoints (for sessions on users' machines), the list endpoint included, while those endpoints are unavailable to your parent organization. The session ID has no influence on it. No key, scope, or setting on the customer's side alters it, and it can be temporary.